Context Editing in the Claude API decides when to clear content by means of thresholds that a developer can configure. A minimum-to-clear setting is also part of its configuration. Clearing has a consequence beyond the content removed: Context Editing affects the prompt cache, so applications that rely on prompt caching should take that effect into account when choosing their settings.